**Not-found and conflict responses on a Claude Tag channel update**

A 409 status after a request to change a Slack channel's Claude Tag settings corresponds to the code `slack_channel_set_up_settings_conflict`. A 404 has two specific possibilities, `slack_channel_set_up_environment_not_found` and `environment_not_found`, so check `error.details.error_code` to learn which one was returned. All three codes belong to the Claude API's beta Update Slack Channel endpoint, which can additionally respond with the general HTTP errors.